One customer of Omar's pest-control business has new details, another has moved away, and a third just signed up. The calling roster in Zoom Contact Center already exists, so Omar's contractor only has to edit, remove and add single entries in it, then check the result.

Individual contacts inside an outbound campaign contact list have their own pair of classic OAuth scopes (named permissions, each mapped to APIs), separate from the `contactlist` scopes that handle whole lists. In the Zoom plugin's classic scopes reference in anthropics/knowledge-work-plugins, `contact_center_outbound_campaign_contacts:write:admin` covers Create a campaign contact list's contact, Update contact on a campaign contact list and Remove campaign contact list's contact. To check the outcome, the contractor also requests `contact_center_outbound_campaign_contacts:read:admin`, which covers Get a campaign contact list's contact and List campaign contact list contacts.